A warehouse supervisor asks when the new forklift training starts, and the search across her company's tools turns up only three items: a chat message, an email and a shared document. She wants to see what each one says. In the enterprise-search plugin from Anthropic's knowledge-work-plugins repository, the knowledge-synthesis skill, which merges search results into one answer, treats 1-5 results as a small result set. For that tier it tells Claude: "No summarization needed — give the user everything." Each result is presented with its context, in this shape:

```
[Direct answer synthesized from results]

[Detail from source 1]
[Detail from source 2]

Sources: [full attribution]
```

The supervisor therefore reads a direct answer first, then the detail from each result, then full source attribution. Grouping by theme and high-level overviews belong to the skill's medium and large tiers.